A game studio's analyst tool lets producers tick boxes to slice Claude costs in several ways at once. Simple selections work, but some combinations that include projects or their cost labels come back as `400` errors. The developer has been hiding the response behind a generic "try again" banner.

The tool calls the Usage and Cost Analytics API, where grouping by project or project tag is in beta (header `analytics-usage-cost-2026-08-24`). A project tag is a key and value attached to a project. Grouping by these dimensions has limits, and a request that breaks one returns `400`.

The error message states the limit that was broken, so the developer should read or log it instead of discarding it. The remedy is to change the request so that it fits that limit, for example by adjusting which combinations the tool lets producers choose.